**Q: I've always trimmed old messages by hand and pasted in my own summary. Can I keep doing that on Claude Fable 5.2?**

That habit conflicts with the prefix check, which tests whether the `system` prompt, `tools`, or any earlier message before a thinking block has changed since the model produced it. On Claude Fable 5.2, a request that fails the check gets a 400 error, so the history needs to stay append-only.

The supported route is compaction on demand, a beta feature enabled with the `compact-2026-09-04` beta header. It replaces older turns with a summary, and you still choose when that happens. Mid-conversation tool changes, also in beta, serve the same append-only goal when your tool list has to change. Confirm model and platform availability for each feature before relying on it.